Suppose Claude is partway through a series of tool calls in Claude Code and you think of a correction. You don't have to wait for the turn to finish or interrupt it. Type the correction and press `Enter`: once the running tool calls complete, Claude receives it and can act on it inside that same turn. If the turn finishes while messages are still waiting, they go out on their own, first typed first, without you pressing anything else. This behavior comes from Claude Code's queue for messages sent while Claude works.